# Worked example: tracing cache tokens through delegated work in Claude Code

A developer working in Claude Code delegates a search to a subagent and later runs a workflow that fans out to four agents whose requests start identically. The API reports two counts on every response: `cache_creation_input_tokens`, the tokens written to the prompt cache on that turn at the cache write rate, and `cache_read_input_tokens`, the tokens served from it at the model's cached token rate, which is below the standard input rate. Her statusline script reads both from the `current_usage` object as she works.

**Step 1: the subagent starts.** It has its own conversation, system prompt, and tool set. The cache matches on the prefix, meaning the start of the request, and this prefix differs from the parent's. The subagent's first request therefore gets nothing from the parent's cache, and it builds up its own cache over the following turns.

**Step 2: the result comes back.** The call and the result are added to the end of the parent conversation. Nothing earlier has changed, so the parent's cache remains usable.

**Step 3: the fan-out.** All four agents share a prefix. By default Claude Code lets the first agent go and holds the other three for up to 5 seconds. This gives their first requests the chance to read the prefix the first agent cached.

**Step 4: the team view.** Her manager wants the same picture for everyone in the organization. Claude Code's OpenTelemetry exporter supplies it, reporting cache read and cache creation tokens broken down by user and session.